Picking the right tool out of several and making sense of its output are two steps where reasoning helps an agent. The Claude API lets Claude apply reasoning to both, because turning on thinking does not rule out tools. For example, a Claude Opus 5.6 request can define a weather tool in `tools` and set `thinking: {"type": "adaptive"}`, and Claude might think before it calls the tool. The caller has to return the `thinking` blocks of the latest assistant message with the tool result. Anthropic calls this combination thinking with tool use.